Claude for small business comes with a simple plan recommendation from Anthropic: Pro for one person, and Team for a business with more than one person. Both plans are month to month. Anthropic also says that most owners using the offering run businesses with under ten people, and that many of them work solo.